**Q: I'm new to the Zoom Video SDK on Linux. What does BotDelegate.cpp do in the Zoom plugin's session-join example?**

BotDelegate.cpp holds the bot's event handlers. The example is part of the partner-built Zoom plugin in the anthropics/knowledge-work-plugins GitHub repository. The file starts with `#include "BotDelegate.h"` and implements the callbacks declared for the `BotDelegate` class, which extends the SDK's delegate interface, `IZoomVideoSDKDelegate`. A callback here is a method that runs when an SDK event occurs.

The implemented callbacks cover session join and leave, errors, users joining and leaving, user video and audio status changes, password prompts, host, manager and name changes, and raw audio. Most of them log what happened with `printf`, as the first line of `onSessionJoin()` does:

```cpp
printf("[EVENT] Session joined successfully!\n");
```